The address https://ffmpeg.org/releases/ffmpeg-7.0.2.tar.xz is given as a source code location in `THIRD_PARTY_NOTICES.md`, the attribution file of the anthropics/skills repository on GitHub. It sits under the heading for the GNU General Public License v3.0. The component it belongs to, copyrighted 2000-2024 by the FFmpeg developers, is FFmpeg at version 7.0.2.